Two Infor product lines take different routes into Claude for Manufacturing. CloudSuite/LN goes through REST APIs via Infor ION at Tier 3 and cannot use the connector built for its sibling. That sibling has a per-tenant MCP server run as the company's own, which offers write operations that the plugin leaves unused, staying read-only. Should one of its tool calls fail with an error, the known-systems reference directs Claude to let the user know and switch to a file export. The product is Infor M3, a supported Tier 1 system.